Some tools should be declared early but held back until later, such as one that becomes relevant only in the final stage of a task. In the Claude Messages API, listing a tool in `tools` normally offers it to the model from the start of the conversation. Under the mid-conversation tool changes beta, the tool can remain withheld until a `tool_addition` block in a `role: "system"` message surfaces it. Getting that behavior means declaring the tool with `defer_loading: true`.